# How Claude Desktop checks policy in a WSL Code session

An organization that manages Claude Desktop sets a policy, and Claude Desktop sends those policy values to Claude Code when a session starts. Claude Code has managed settings of its own, however, and these can replace what Claude Desktop sent. The policy status check exists to detect that replacement.

Code sessions that run in WSL (Windows Subsystem for Linux) have their own version of this check, separate from the one for sessions on the device itself and the one for sessions over SSH. In it, Claude Desktop puts a question to Claude Code: do you apply the organization's policy values in this session? The WSL check needs Claude Desktop 18.19841.0 or later.

## When the question is asked

Two version thresholds set the timing:

| Claude Desktop version | Behavior in a WSL Code session |
|---|---|
| 18.19841.0 or later | Asks each time Claude Code starts in WSL |
| 19.56994.0 or later | Also asks again after each turn, if Claude Code answered no |

The repeated question depends on the answer. It follows only a reply from Claude Code that it doesn't apply the values.

## What a "no" leads to

A negative answer alone is not reported to the user. The second condition is that a limit from the policy is missing from the managed settings that Claude Code applies instead. When both conditions hold, Claude Desktop does not end the session. The user can keep working, and the session displays a message about the policy. Administrators should therefore read the check as a way to learn about a gap, since it doesn't block work in the affected WSL distribution.